Each shop on an e-commerce product-description tool gets its own subdomain, and the developer wants customers returned there after approving billing. She also plans to use the shop's name as the value that ties the callback to the request.

Claude Platform OAuth (beta, subject to change) constrains both in the pushed authorization request (PAR). `redirect_uri` must exactly match a registered redirect URI and can be up to 2,048 characters. There's no wildcard matching, apart from local-development URIs registered with an asterisk as the port. She registers one callback and forwards shops from there.

A shop name won't do for `state`, which is a random, single-use value of up to 2,048 characters that her app checks on the callback. For `scope`, she sends `billing:attribution`, or `billing:attribution offline_access` to also receive a refresh token.